**I always assumed Claude's Drive connection was read-only. Can it put files there too?**

Yes, the Google Drive connector writes as well as reads. Claude can upload any file type, with an optional automatic conversion to Google formats, and it can create folders. It can also share, move, and trash files; by default, outside Auto mode, Claude asks for your approval before each of those three actions.

Files that Claude generates can be saved directly to your Drive too, with one condition: code execution and file creation must be enabled. If Claude can't save something it made to Drive, check that setting first.